**New to this. I'm about to let Claude browse for me. How do I keep my private accounts out of its reach?**

Three habits help protect sensitive information in the Claude Desktop built-in browser.

Start by importing cookies only for the sites your tasks need. Every site starts selected during import, so clear the ones you don't want before confirming.

Next, handle payments, banking, and medical accounts yourself, in your own browser.

Finally, clear your browsing data after signing in to a site you don't want Claude to use again. Open the browser panel's **⋮** menu and select **Clear browsing data**. You'll have to sign in to your sites again afterward, and the browser in Claude Code may be signed out too.